**Memo: what message threads do and don't change in our cost model**

To: the team that budgets Claude API usage
Re: moving the research agent to message threads

Message threads are a beta Messages API feature (header `message-threads-2026-08-12`). After a first request that carries the whole conversation, each turn uploads only its new messages and the previous response `id`. The benefit is smaller requests and a lower, steadier time to first token.

**Prices and limits.** Threads alter neither pricing nor rate limits. Smaller uploads are not a discount, and the forecast should not treat them as one.

**Rejected requests.** A request refused with `thread_not_found`, `thread_fingerprint_mismatch`, `thread_already_continued`, `thread_continue_in_flight` or `thread_unsupported_request` never reaches the model and uses no tokens. It also leaves the thread and its expiry time untouched. Count these as zero-token events.

**Estimating tokens.** Our estimator calls token counting with the same body that goes to the Messages API. That has to change, because token counting answers a request containing `thread` with a 400 error. The estimator must send the entire conversation plus `system` and `tools`, even on turns where the live request holds one new message.

**Overnight jobs.** The work that we submit through Message Batches stays unthreaded. A batch item that includes `thread` shows up in the batch results as an `invalid_request_error`.

**Prompt caching.** A request with `thread` may hold no more than 4 `cache_control` breakpoints. One of our prompt templates places 5, which would be refused with a 400 `thread_unsupported_request` error and `cache_control` listed in `error.details.unsupported`. That template needs to lose a breakpoint before the switch.